When APIs seem to be missing from a Zoom Apps SDK integration, the cause may be that the app is running in a different context from the one the developer expected. Running contexts have names such as `inMeeting`, `inMainClient` and `inWebinar`, and a mismatch between them often shows up in this misleading way. Confirming the context, along with confirming that Marketplace lists the app type as Zoom App, is step 1 of the Zoom plugin's Zoom Apps SDK preflight runbook, headed "Confirm App Type and Context".